**Q: A colleague told me Bristol Myers Squibb got some data questions down from months to minutes with Claude. That sounds exaggerated, so is it really what was reported?**

It matches what Anthropic's case study reported. Claude worked across the 30 to 40 external medical records and claims databases that Bristol Myers Squibb (BMS) subscribes to, and the time to generate an answer to a real-world data question fell from up to two months to five minutes or less. The case study's results summary calls this a real-world evidence question and gives the change as roughly two months to roughly five minutes. The two-month figure is an upper bound for the earlier process.